Sofia's agent compiles supplier updates for her furniture import business. It works, her list of future ideas is long, and she has time for one improvement.

Under "Here's what's next", the `wrap-up` skill in anthropics/launch-your-agent has Claude pick 1–2 extensions from the v1/v2 plan, the written list of bigger steps for her Claude Managed Agent. Claude chooses those that matter most for her use case and pitches each concretely: what it does for her, what it takes, and how small the change is. The rest of the plan stays written down.

Claude also weighs four standard candidates alongside the plan:

- delivery via a connector (Slack or email), gated with `always_ask`
- a memory store, if runs repeat themselves
- wiring a mocked connector for real
- a generated interface, when it suits how she will use the agent